**Q: I write requirements docs for a living and I'm curious: what did that process look like at HubSpot before they had Claude Cowork?**

Jon Blackwell, Manager of Business Systems at HubSpot, described writing a Business Requirements Document (BRD) as the part of every project that nobody looked forward to. The process was "the same every time, and not in a good way," Blackwell said in Anthropic's Q&A with HubSpot leaders. Before Claude Cowork, it involved reviewing handwritten notes, comparing versions across the team, and coordinating reviews before anything could be finalized. According to Blackwell, those steps added up to days or weeks of overhead before the real work could begin.